The effort level and the thinking settings on the Claude API form part of the prompt itself, which means that altering them alters what the prompt cache holds. The exact damage varies by setting and by model. For planning purposes, the recommended assumption is simple: any change to the thinking type, the thinking budget or the top-level effort invalidates the entire cache.